**Design note: who touches Claude Code's saved login**

After you sign in, Claude Code keeps a saved login that holds an OAuth token, and that token is renewed over time. Knowing where the login lives and what uses it explains several repeated-logout problems.

**Storage on macOS.** The usual home is the login Keychain. Claude Code falls back to the plaintext file `~/.claude/.credentials.json` when the Keychain rejects the write, which can happen when it is locked in an SSH session or when its password has drifted from the account password. The fallback has a limit: a Console login that creates an API key does not succeed until the Keychain can be written again.

**Sharing among sessions.** All parallel Claude Code sessions on one machine use the same saved login. They coordinate the renewal, so only one process refreshes the token at any moment.

**An earlier failure.** Versions before v2.1.211 had a weakness around sleep. When the machine woke, two sessions could renew using the same token. The saved login was then revoked, and each open session prompted for login simultaneously.

**Outside programs.** Some software that is not Claude Code can use the saved login too, such as a tool that reports your usage. When `Login expired` keeps appearing and you run a program like that, test it directly: quit the program, then run `/login` in Claude Code. If the logouts stop, keep the program from starting again.